A backend developer hears that an agent in the cloud will control a game character running on her laptop. She assumes she will have to open a port or start a tunnel, and she would rather not. Agent Battle, the Minecraft workshop on Claude Managed Agents in Anthropic's `cwc-workshops` repository, needs neither.

The direction of the connection is the reason. Her local Minecraft bot connects outbound to the event server, and the cloud agent reaches the bot through that connection which the bot itself opened. According to the workshop's README, nothing on the participant's machine is exposed to the internet and no tunnels are created. The link is made during setup: `/cwc-setup` in Claude Code, or `./setup.sh`, connects the bot to the event relay.